`oauth.autoConnect` signs a person in to a managed MCP server in Claude Desktop on 3P without a Connect press, and Windows adds a condition. With Entra ID as the identity provider, the `managedMcpServers` entry sets `oauth.authFlow` to `broker`, which runs sign-in through the OS identity broker. Any other provider must accept the Windows sign-in.

```json
"oauth": {
  "clientId": "<client-id>",
  "tenantId": "<tenant-id>",
  "scope": "api://<app-id>/<scope>",
  "authFlow": "broker",
  "autoConnect": true
}
```